# Where a Claude Tag bundle applies

A bundle is a named set of access, such as connectors and allowed domains, that you create in Claude Tag on claude.ai. Claude Code sessions on self-hosted runners can use bundles through the self-hosted Agent Proxy, a proxy in your own network that is in public beta and needs Claude Tag set up. Creating a bundle isn't enough on its own, because a session can use a bundle only in the places where that bundle applies.

Those places are chosen on the bundle itself. In **Organization settings > Claude Tag**, find **Claude's access**, open the **Bundles** tab, open the bundle, and set the switches under **Where it applies**.

**Slack, a workspace, or a channel.** A bundle applied to one of these reaches the Claude Tag sessions there. The audience can be wider than your Claude user list: by default, a Slack user in that place needs no Claude account to ask Claude to use the bundle. You can restrict who can use Claude in Slack if that default is too open.

**Everywhere.** This switch extends the bundle to other cloud sessions as well, for example the ones people start at claude.ai/code. The reach includes cloud sessions in Anthropic-hosted environments, not just your self-hosted ones. While **Everywhere** is on, there is no way to confine the bundle to the sessions of a single self-hosted environment.

**PR Steward.** PR Steward has a switch of its own, and it receives the bundle's credentials only when that switch is on.